"Will people only ask it questions, or will they actually get work done with it?" A product analyst raises this while studying chat-based access to project data. Smartsheet's numbers for its Smartsheet MCP Connector for Claude, which lets people manage Smartsheet work from a Claude conversation, address the point. The company reported that 48% of all connector usage went beyond querying data: users created sheets, updated rows and flagged risks through Claude. Drew Garner, Smartsheet's SVP of AI & Data Platform, said of this pattern, "That's not chat. That's execution." The analyst's follow-up concerns onboarding, and Smartsheet reported on that too. Users discovered 27 distinct capabilities of the connector through natural conversation alone, with zero documentation or training.